**Download Plugin Version Archive (Claude API, organization endpoints)**

Download Plugin Version Archive is the Claude API organization endpoint that downloads the `.zip` archive of one Plugin version. The archive is delivered exactly as stored. The operation uses GET, and its path adds a `/content` segment after the `{plugin_id}` and `{version}` placeholders:

```
GET /v1/organizations/plugins/{plugin_id}/versions/{version}/content
```

Without the trailing `/content`, the same path belongs to Get Plugin Version, a separate operation that retrieves one version of a Plugin.